**`.tool_input.file_path` in Claude Code hook scripts**

The field `.tool_input.file_path` holds the path of the file that Claude just edited or wrote when a Claude Code hook matches `Edit|Write`. A bash hook script extracts it with jq and stores it in a variable for later checks:

```bash
file=$(jq -er '.tool_input.file_path')
```

A script written this way depends on jq being installed. Claude Academy's example hook, `api-policy.sh`, uses this line to decide whether the changed file is an API endpoint that needs a policy check.